"Where does the Anthropic API key go?" asks Mei, a backend developer who is porting a key-registration job to Claude Platform on AWS and has only AWS credentials in her environment.

It doesn't go anywhere in this request. The beta Create External Key endpoint, which registers a KMS key as an organization-owned config that workspaces attach to for encryption, takes `Authorization: Bearer $ANTHROPIC_API_KEY` at `api.anthropic.com`. On Claude Platform on AWS, the request is signed with AWS Signature Version 4 (SigV4) instead. Two curl options replace the bearer header:

```bash
--aws-sigv4 "aws:amz:$AWS_REGION:aws-external-anthropic" \
--user "$AWS_ACCESS_KEY_ID:$AWS_SECRET_ACCESS_KEY"
```

The first gives the region and service to sign for, and the second supplies the access key ID and secret access key. Mei posts to `https://aws-external-anthropic.$AWS_REGION.api.aws/v1/organizations/external_keys`, adding the `x-amz-security-token` and `anthropic-workspace-id` headers that Anthropic's sample request also carries.